**Does losing `thinking` blocks affect quality or token spend in my app? Is there a way to see numbers?**

If your project has an eval, yes. `/claude-api preserved-thinking-migration`, a subcommand of the `claude-api` skill in Claude Code, then compares two things with and without dropped `thinking` blocks: the scores and the token usage. Blocks get dropped when code edits the `system` prompt, `tools` or messages ahead of them, which breaks preserved thinking on the Messages API. The comparison depends on the eval being in your project. Either way, the skill reports which conversations lose blocks, at which turn and why, plus counts before and after its fixes. Test requests and replays are billed at the model's normal rates.